Renee directs a sales team whose performance dropped 30% last quarter. She wants Claude to analyze why, and she worries that a bare "what went wrong?" will skip angles that her executives are sure to raise.

Process steps address that worry. These are specific steps written into the prompt, and they can force Claude to consider areas it might not naturally explore without specific direction. For a sales decline, the areas worth naming are market conditions, individual performance, organizational changes and customer feedback:

```
Analyze why our sales team's performance dropped 30% last quarter.

Steps:
1. Consider market conditions
2. Consider individual performance
3. Consider organizational changes
4. Consider customer feedback
```

Each step directs Claude to one perspective, so it thinks through all four before it generates the final analysis.